`ENCRYPTION_KEY` is the shell variable that holds the credentials encryption key during a Kubernetes install of self-hosted Claude Managed Agents. The server encrypts its stored credentials with this key.

```bash
ENCRYPTION_KEY=$(openssl rand -base64 32)
kubectl -n cma-server create secret generic cma-server-keys --from-env-file=/dev/stdin <<EOF
CMA_SERVER__API_KEY=$(openssl rand -hex 32)
CMA_STORE__CREDENTIALS_ENCRYPTION_KEY=$ENCRYPTION_KEY
EOF
```

Run `echo "$ENCRYPTION_KEY"` to print the value, then save a copy somewhere outside the cluster, because a restored database needs it.